Seeing `cagt_…` identifiers on an artifact's sharing record in the Compliance API feed (GET `/v1/compliance/activities`) does not by itself mean an agent grant changed. These identifiers name Claude agents whose channel holds access, and the after-change lists repeat standing grants on each update to an artifact shared with agents, staying empty when no agent has access. On `claude_artifact_sharing_updated`, view access appears in `read_agent_ids` and edit access in `write_agent_ids`, to be compared with `previous_read_agent_ids` and `previous_write_agent_ids`.